**The `aws-external-anthropic:Capability` condition on Claude Platform on AWS**

`aws-external-anthropic:Capability` is used in an IAM condition to limit which Claude Console role a principal can select on Claude Platform on AWS. Its values are `admin` and `developer`. For the limit to hold, the sign-in permission `aws-external-anthropic:AssumeConsole` must be allowed only in a statement that has this condition. Any other statement allowing the permission, such as one that allows `aws-external-anthropic:*`, allows both roles.